A game studio's character-dialogue service sends the same long world description to the Claude API on every turn. The developer suspects reusing it would help, but wants to start by comparing models.

A measured latency search settles caching before it sweeps model, effort and thinking. He picks one representative request shape and times it cold against cached, repeating the comparison. If caching is kept, it joins the baseline, the setup that every candidate is compared against.

Timing shows seconds only, so caching still has to meet the eval, his set of scored tasks. Because this search is what turned caching on, the first pass carries one baseline without it. That gives him a cached and an uncached baseline on the same tasks.